A new Claude Agent SDK project needs several things before development begins: the latest SDK version installed, project files and configuration in place, and environment files such as `.gitignore` and `.env.example`. A working example fitted to the intended use case is supplied as well. All of these come from running one command in the Agent SDK Development Plugin, Anthropic's tool for Python and TypeScript SDK applications, and that command is `/new-sdk-app`.